Marisol manages a small events agency, and her staff have been handing tasks to Claude in their shared channels for a while. She finished the Claude Academy course "Introduction to Claude Tag" and now wonders whether her team actually works the way the course describes. Her plan was to reread every lesson and keep a handwritten tally.

The course already supplies the tool for this. Its lesson on reviewing your team's habits provides a checklist meant for use after the course. It looks at a single channel and goes through it habit by habit, asking what she and her team already do with Claude there. Marisol opens the checklist, keeps one channel in mind, and ticks each habit that her team has in place.